`[SME VERIFY]` is the tag that the `/legal-hold` skill in Anthropic's `litigation-legal` plugin attaches to a hold's scope and custodians. The skill explains that too broad a scope is an operational burden, too narrow a scope is a spoliation risk, and the custodian list is the difference between defensible preservation and a gap argument. It suggests custodians from `internal_owners` in `matter.md` and from common roles: business lead, HR partner if employment, CISO if data. Each custodian's notice uses the house template if one is configured, otherwise the default template.